A clinic's paralegal is calendaring two federal matters: a complaint the clinic filed yesterday that still has to be served, and a judgment in a case against a federal agency that the client may appeal. The Claude for Law School Clinics plugin lists typical ranges for both in the federal table of `legal-clinic/references/plausibility-bands/IL.md`. Rule 4 service of process is given as 90 days after the complaint is filed under FRCP 4(m), a period that the court may extend. A federal civil notice of appeal is given as about 30 days after entry of judgment under FRAP 4(a)(1)(A), or 60 days if the United States is a party, so she has to check who the parties are. The ranges are plausibility windows, and the citations carry the status `[model knowledge — verify]` unless replaced.